**Did HubSpot test Claude on its own work, or just go by public leaderboards?**

HubSpot ran internal benchmarks, built from a battery of engineering tasks taken from real HubSpot work. In those tests, HubSpot found that Claude consistently needed the least human intervention to reach finished solutions. Francesco Signoretti, Engineering Lead on HubSpot's Developer Experience AI team, said Claude Code "did a superior job compared to some of the other tools we were developing or trying when it comes to solving real problems that HubSpotters were tasked with on a day-to-day basis."